An artifact that a user shared outside a Claude Enterprise organization isn't limited to the organization's trusted IP ranges, and neither are Claude Academy, Claude in Slack, or Claude Design. Other artifacts and connectors are limited when they're used in a covered app: Cowork, Remote Tools, the Office add-ins, Claude in Chrome, Claude Code (signed in with a Claude account), or Claude on the web, desktop, or mobile. That split defines the coverage of the beta Claude Enterprise IP allowlist.